**Worked example: setting up a clinic with four practice areas**

Suppose a professor supervises a law school clinic that handles immigration, housing, family and consumer matters, and runs the one-time setup skill of the legal-clinic plugin from the anthropics/claude-for-legal repository:

```
/legal-clinic:cold-start-interview
```

When the interview reaches seed documents, the professor mentions that immigration and housing clients fill out different intake forms. The skill directs Claude to take all of the forms in that situation, since intake forms are where the practice-area-specific fields come from and they become the backbone of `/client-intake`, the plugin's intake command. The professor also shares a scrubbed example case file, whose purpose is to show what a well-documented case looks like in this clinic.

Next the interview asks which documents students draft most often in each area. Imagine the professor's answers match the common documents that the skill itself lists. For immigration, those are the asylum application (I-589), the motion to change venue, the client declaration and the FOIA request. Housing brings the eviction answer, demand letter, repair request and motion to stay. Family practice adds three: the protective order petition, custody motion and financial disclosure. On the consumer side are the debt validation letter, the FDCPA demand and the answer to a collection suit.

These fourteen documents become the template set for `/draft`, the plugin's drafting command. If the professor already has, say, an eviction answer template, Claude is to ingest it, and the documents without templates are noted as ones to build. A student who later asks `/draft` for a document outside the list gets a generic first pass.